Oluwaseun, a consultant, builds Claude-based assistants for several clients, and each client monitors its software with a different vendor's product. He worries that following Claude requests will force every client onto one particular vendor, and he also wants to know where to find instructions for connecting things.

According to Anthropic, OpenTelemetry tracing on the Claude Platform works with any OpenTelemetry-compatible tool. The test for each client is therefore whether its monitoring product is compatible with OpenTelemetry, not which company sells it. For instructions, Anthropic points to setup guides from its partners. Oluwaseun can go through his client list, confirm OpenTelemetry compatibility for each tool, and look for a partner's setup guide where one matches. The tracing feature is generally available on the Claude Platform.